**Spotted `Anthropic::FilePart` in a pull request. What is it for, and when would I use it over plain file contents?**

`Anthropic::FilePart` is the Anthropic Ruby SDK's way to control how an upload is labeled. You give it the contents first, then `filename:`, `content_type:`, or both, and pass the resulting object as `file:`.

```ruby
anthropic = Anthropic::Client.new
file = Anthropic::FilePart.new(File.read("/path/to/file"), filename: "/path/to/file", content_type: "...")
file_metadata = anthropic.files.upload(file: file)
puts(file_metadata.id)
```

Replace `"..."` with the content type that you want sent. Reach for `FilePart` when you need to choose the name or type yourself. If you don't, `anthropic.files.upload` also takes file contents, a `StringIO`, or a `Pathname` directly.